**Two questions to answer before sending an approval request**

Before a Linked billing customer approves your app a second time, ask whether their connection is still active. If it has ended, skip the unlink and send them straight to approval. If it's active, ask whether it has a refresh token, counting one that you misplaced. A yes means that the unlink comes first and the approval second. A no means that you leave the connection alone, with one exception: a leaked access token calls for an unlink. The state of the connection therefore settles the choice. Linked billing belongs to Claude Platform OAuth, a beta service.